**Running git on a checkout you don't fully control**

Olena reviews infrastructure changes. A colleague wants a script on the session hosts that runs git against whatever repository Claude has been editing, and she asks whether that repository's git settings could make the script launch some other program.

The script is the reference Stop hook for Claude Code self-hosted runners, which prompts Claude to commit and push when it finishes responding. Self-hosted environments are in public beta on Team and Enterprise plans. The script runs outside Claude Code's Bash sandbox, so it hardens its own git calls:

```sh
GIT_OPTIONAL_LOCKS=0
export GIT_OPTIONAL_LOCKS
git() { command git -c core.fsmonitor= -c core.hooksPath=/dev/null "$@"; }
```

With this in place, the calls skip some git features that can start a program named in the checkout's git settings. They don't skip all of them. Olena should keep these lines in the script, avoid counting on the sandbox alone, and isolate sessions as part of hardening the deployment.